`icons` is an optional array of `Icon` objects on a Model Context Protocol (MCP) `ResourceTemplate`, holding sized icons that a client can display in a user interface. Under schema version 2026-07-28, clients that support rendering icons MUST support at least `image/png` and `image/jpeg` (and `image/jpg`). They SHOULD also support `image/webp` and `image/svg+xml`; SVG images are scalable but require security precautions.

```json
"icons": [
  {
    "src": "https://example.com/folder-icon.png",
    "mimeType": "image/png",
    "sizes": ["48x48"]
  }
]
```